**One command outside the sandbox, the next ones back inside**

Sometimes a command in Claude Code has to run outside the sandbox. As of January 5, 2027, that exception stopped carrying over: Claude returns to the sandbox for the commands that come next. From the same date, users who exit or press ← are warned if a sandboxed command still running will lose its network access. Both changes shipped in Claude Code 2.1.359.